**Timeline of a demand letter under `/demand-draft`**

The `/demand-draft` skill in Anthropic's litigation-legal plugin drafts demand letters; the user sends them. Its instructions and checklist lay out this sequence.

**Drafting.** The skill tells Claude to show the letter in chat as plain text and revise it on request. The final .docx is written only after the user approves.

**Before sending.** The signer gives the letter a last read. Every `[VERIFY]` flag is resolved, and every `[CITE]` placeholder is filled and put through a citator to confirm good law. Privilege markings follow house style. Settlement-communication markers match what the intake specified, and so does the substance. Internal copies are cleared, an insurance tender goes out if house practice calls for it, and any uncleared conflicts are confirmed.

**Send day.** Delivery is made by certified delivery, email or both. Proof is kept, such as a certified receipt, an email read-receipt or a courier confirmation. Copies go to the people on the distribution list.

**After sending.** The compliance deadline goes on the calendar, and an escalation plan records the next step and date if no response arrives.

**Typically deadline plus 2 business days.** A follow-up check-in, calendared after the send, falls here.

**Materiality call.** The checklist closes by recording whether the skill's heuristic rates the demand material or immaterial, the reason (demand type, exposure or counterparty type), and the user's own call. A material demand proceeds to `/litigation-legal:matter-intake` with `source: demand-letter` pre-populated from the intake. An immaterial one remains a demand-letters record only.